**Q: Three dated type strings for Claude's code execution tool. Separate products, or a progression?**

A progression, with each version building on the one before it:

- `code_execution_20250825` is the base: Bash commands and file operations.
- `code_execution_20260120` keeps those and adds REPL (interactive interpreter) state persistence plus programmatic tool calling, where code in the sandbox calls the request's other tools.
- `code_execution_20260521` uses the `code_execution_20260120` runtime unchanged and updates the tool description, telling Claude about the 90-second wall-clock limit on each Python cell in programmatic tool calling.

The exception is Claude Haiku 4.5. It accepts all three strings, but neither programmatic tool calling nor REPL state persistence is available on it, so the two newer versions act like `code_execution_20250825` there.